The Python SDK for the Claude API sends its requests through an HTTP library, and that library changed at the 1.x major version. In `anthropic` 0.x the library was `httpx`. From the upgrade to 1.x, the job belongs to a maintained fork of `httpx`, whose name is `httpx2`.